**Questions and Answers About the Zscaler Plugin for Claude**

*Which Zscaler products does the plugin cover?*
Its Claude marketplace listing names six:

- ZPA, for private access
- ZIA, for internet access
- ZDX, for digital experience
- ZCC, the client connector
- EASM, for attack surface
- Z-Insights, for analytics

*What comes with it, and where does the server run?*
The plugin includes the Zscaler MCP Server together with skills and slash commands. The server runs on the user's own computer.

*Can the plugin create things, or does it only report?*
It can create things. Creating and managing policies is among the uses on the listing, and the `/create-access-rule` command is a concrete case. That command creates an access policy rule in ZPA with v2 conditions, for the purpose of application access control.

*How does an admin obtain a logout password for a Zscaler Client Connector user?*
The `zcc-generate-logout-otp` skill produces a One-Time Logout Password, abbreviated OTP, for a ZCC user. It walks the admin through a sequence:

1. The admin starts from a user identifier.
2. The device is looked up.
3. A confirmation step follows.
4. The OTP is retrieved.

*What counts as a user identifier for that skill?*
Either an email or a device name serves as the starting point for `zcc-generate-logout-otp`.